**Claude Code: "Your organization requires an API key"**

`Your organization requires an API key. Create one, or ask your admin.` is a Claude Code message telling the user that the organization calls for an API key. The fix is made at the `/login` prompt: among the Console sign-in options, choose **Create an API key**. As the message text says, asking the organization's admin is the other route.